Someone who wants to look for a trusted cause through Claude, whether to give money or to volunteer time, can use a plugin made for finding and engaging with verified nonprofits. That plugin is called Benevity, and it appears on the Claude marketplace at the address claude.com/marketplace/plugins/benevity. The listing names both purposes for a search: causes to donate to and causes to volunteer with.